A 2:00 AM outage is the example one co-founder used to show how an AI coding tool helps in an incident. Scott Dietzen of Augment Code claimed, in an Anthropic customer case study, that a developer who asks Augment's chat about the issue is immediately oriented toward the solution. His reason for trusting the answer was the AI's understanding of how all the components interconnect. Augment builds its tools with Claude on Google Cloud.